**Q: Checking my reading of the commerce-agents orchestrator: the system text and tool list are built once at startup, not on every turn. Right?**

Right, for the Messages API runtime in anthropics/commerce-agents, which lives in each role's `runtime-messages-api` `orchestrator.py`. The work happens at three frequencies:

- Once per process, `ShoppingAgent.__init__` and `MerchantAgent.__init__` build the static text and `_tools`.
- Once per turn, `stream_turn` appends the context message, which carries the per-request material.
- Once per model call, `stream_turn` calls `build_request_messages`.

The `commerce-prompt-caching` skill lists rebuilding the static text or the tool list inside the turn, instead of in the constructor, among the things that break a cache hit.